**Delete draft**

**Delete draft** is the control in the developer portal for Anthropic's directory that removes a plugin draft you haven't submitted. Open the plugin from **Submissions** at claude.ai/directory/manage and select it, and the draft leaves your list. It applies only before submission. Once a plugin is in review, the portal offers **Withdraw submission** instead, and once it is live in the directory, the control is **Delist plugin**.